**We're on a paid Claude plan. Is the Claude Tag API generally available to us?**

That depends on which plan you have, and the API isn't generally available to anyone yet. The Claude Tag API, which lets your systems create bundles, add credentials and domains to them, and attach them to Slack channels, is in beta. It is available to organizations on a Claude Enterprise plan. Confirm that your organization is on Enterprise before you build against it. Requests also carry a beta header, alongside the version header:

```
anthropic-version: 2026-10-21
anthropic-beta: experimental-claude-tag-2026-10-21
```